**Should every app tell Claude Opus 5.6 to undershoot length limits? A colleague wants it in our default system prompt.**

Only apps with a strict limit should. Claude Opus 5.6 can go slightly over a word or character limit, and Anthropic's sample system prompt text for this opens:

```text
When you're given a maximum word or character count, by the user or in these instructions, aim for about 70% of it, because your replies come out longer than you estimate.
```

With the full sample text, which adds exceptions and scope rules, nearly all replies in Anthropic's testing stayed within the limit. Most landed about 20 percent under it. It isn't a guarantee, because the model can still go over the limit to include safety information.